**Choosing the sandbox runtime outside GKE**

Some Kubernetes nodes support neither gVisor nor Kata. On Amazon EKS, AKS or any other non-GKE cluster, self-hosted Claude Managed Agents can then run its sandboxes under `runc`, at the cost of weaker isolation, because each sandbox uses the same kernel as its node. The standard requirement for a cluster with `platform` set to `generic` is a sandboxed runtime, gVisor or another, exposed as a RuntimeClass. The chart learns which one to use from the value `runtimeClass.name`.